# Filesystem rules for the sandbox in the TypeScript Agent SDK

The TypeScript Agent SDK (`@anthropic-ai/claude-agent-sdk`) can execute commands in a sandbox, which you configure through the `sandbox` option of `query()`. That option has the type `SandboxSettings`, and sandbox mode is off until `enabled` is `true`. Read and write restrictions belong in its `filesystem` property, whose type is `SandboxFilesystemConfig`:

```typescript
type SandboxFilesystemConfig = {
  allowWrite?: string[];
  denyWrite?: string[];
  denyRead?: string[];
  allowRead?: string[];
};
```

All four properties are optional arrays of file path patterns, and each defaults to `[]`.

Two of them govern writing. Patterns in `allowWrite` are granted write access, and patterns in `denyWrite` are refused it. One case needs care: to block sandboxed writes to a file inside the session's working directory, put the file's absolute path in `denyWrite`.

The other two govern reading. Patterns in `denyRead` are refused read access. `allowRead` makes exceptions to that denial, because its patterns re-open locations for reading inside a `denyRead` path. Keep the pair together: when you set `denyRead` in the `sandbox` option, set `allowRead` in the same option.

```typescript
sandbox: {
  enabled: true,
  filesystem: {
    allowWrite: ["/srv/build-output"],
    denyWrite: ["/srv/app/package.json"],
    denyRead: ["/srv/shared"],
    allowRead: ["/srv/shared/templates"]
  }
}
```

Suppose that the session works in `/srv/app`. This configuration grants write access to `/srv/build-output` and protects `package.json` by naming its absolute path. It also closes `/srv/shared` to reading, except for the `templates` directory within it.